After an hour of back-and-forth with Claude, Priya, a parent helping with a school science fair, has a finished HTML schedule sitting in the chat. It looks the way she wants, and she needs other parents to be able to open that same page.

The put-page-online component of the WeInc plugin for Claude is meant for this moment: the user has a page, artifact or HTML in the chat and wants it published. The listing's example phrases are "put this online", "publish this page", "host this" and "give me a link to share this". According to the listing, put-page-online saves that exact page to WeInc.

Since Priya's schedule is already done, this fits better than make-website, the WeInc component for asking for a website. With the plugin added, she could type "give me a link to share this".